**Q: I already understand that the context window is finite. What working habits actually get more out of it?**

Claude Academy's AI Capabilities and Limitations course teaches three strategies for using an AI model's context window as leverage:

1. **Front-load important material.** Put key instructions and references at the start, since critical information buried in the middle of long input can be missed.
2. **Chunk long work.** Split a big job into pieces, because very long documents and conversations fall in the model's limitation zone.
3. **Re-supply critical context.** Provide the essentials again when they matter, because the model responds only to what is currently in its window.

For a long report, that could mean opening with your constraints, working one part at a time, and restating the constraints whenever you start a fresh conversation.